While triaging alerts for a hardware troubleshooting chatbot, an on-call developer sees the same reason, `prefix_binding_mismatch`, paired with two different types. The entries come from `input_transformations`, the array that Claude API responses include under the beta header `thinking-binding-controls-2026-08-01` on models such as `claude-sonnet-5-5`.

In both cases, the content before a thinking block isn't what the block recorded. That is a failed prefix check in preserved thinking, and it is the developer's to fix by finding what the code changed. The type tells what became of the block:

- `thinking_dropped`: the API dropped the block.
- `thinking_mismatch_allowed`: Claude read the block unchanged, and it is billed. This type appears only where `thinking.block_binding.prefix_mismatch_behavior` is unset, and only on some models.

Neither case produces an error. Sending the header with `"error"` on every request turns such a failure into a 400 error on every model.